Picture a batch of 1,000 moderation requests in which a single one fails. The Message Batches API handles every request on its own, with no data leakage between them, so that failure does not affect the other 999. To find the failed one, read the retrieved results and look for the request marked `errored`, which includes extra error information; the other possible states are `succeeded`, `canceled` and `expired`. The state appears in each request's `result` field.